Nightly exports from a podcast-hosting service go to cloud storage through a Java class called `S3Upload`, which Claude can invoke. An integration test asserts that the requested name equals `s3_upload`, and it fails on every run.

The test has the wrong expectation. When the Anthropic Java SDK turns a tool class's simple name into a tool name, it lowercases all letters and looks at the neighbors of each uppercase letter to place underscores. One is added after a lowercase letter, or after an uppercase letter when a lowercase letter comes next. A digit meets neither condition, so the `U` after `3` gets none, and the tool is named `s3upload`:

```java
if ("s3upload".equals(toolUseBlock.name())) {
    S3Upload tool = toolUseBlock.input(S3Upload.class);
}
```

Here `toolUseBlock` is a beta `BetaToolUseBlock`. If the team prefers the underscore, `@JsonTypeName("s3_upload")` on the class sets that name, because the SDK uses the annotation's value as written.